`Enable Claude Tag in this workspace` and `Enable Claude Tag in this channel` are the per-scope enable switches of Claude Tag, Claude working in a team's Slack. A scope is a workspace or a channel, and these switches are an Enterprise-plan capability. Turning one off is enforced and stops Claude Tag in that workspace or channel. There is an exception: a scope beneath it that has its own On setting stays on until that scope is set back to `Inherit`.